**Q: Am I right that two of the workstreams in Anthropic's dd-checklist skill only apply to some deals?**

Yes. The `dd-checklist` skill in the private-equity plugin of anthropics/financial-services divides due diligence into seven workstreams, and two of them carry a condition. IT / Technology due diligence is marked "for tech-enabled businesses", and Environmental / ESG is marked "where applicable".

The other five appear with no condition attached: Financial, Commercial, Legal, Operational and HR / People. A workstream here is a group of related diligence items. The skill tells Claude to generate a checklist across all the major workstreams and to tailor it to the target company's sector.